**Q: We trace what each agent does individually, but when our agents fail to coordinate we still can't find the cause. What are we missing?**

Probably the interactions between them. Anthropic's guide to building effective AI agents says observability becomes even more critical in multi-agent systems, because agents make dynamic decisions and are non-deterministic between runs, so traditional debugging fails. It says tracing should capture agent decision patterns and interaction structures, not just individual agent behavior, so you can diagnose root causes when coordination breaks down. Without visibility into how agents communicate, delegate tasks and synthesize results, the guide says, debugging becomes nearly impossible once emergent behaviors arise from complex agent interactions.